`agentpolicy promote` and `agentpolicy shrink` appear in the later steps of the openshell-policy demo in anthropics/claude-quickstarts. After the first session has used its approved grant for example.com, `promote` prints that grant as a diff of the profile's starting policy, `policy.yaml`. The demo script applies the diff, standing in for the person who would read it, and the second session then reads example.com with no proposal at all. Finally `shrink` shows which starting grants would be removed for disuse. It refuses when it has too little evidence for its window: "missing evidence is not evidence of disuse."